Background compaction has to stay in a product on Claude Mythos 5.1, and the `compact-2026-09-04` beta is not an option for it. The rewrite will keep tripping the Claude API's preserved-thinking check, which rejects thinking whose preceding conversation changed. Rather than patch code, the team quantifies the loss, picks an explicit `prefix_mismatch_behavior` of `"error"` or `"drop_block"`, and keeps logs of the 400s or the `input_transformations` entries in either case. It then writes down the chosen value and its price so nobody reargues the question. The report labels such a cause *measured and decided*.